A team deciding where an automated pull request review will execute should know that self-hosted environments are not an option for Claude's Code Review. The work happens on Anthropic infrastructure, inside a managed environment. This applies to the Team and Enterprise feature for GitHub repositories. To have Claude review code on your own CI runners, use GitHub Actions or GitLab CI/CD instead.